**Why the batch handler calls `json.loads`**

Python code that handles Claude's batched tool calls decodes each call's input before running the requested tool through the `run_tool` dispatcher function:

```python
tool_name = invocation["name"]
args = json.loads(invocation["arguments"])

tool_output = run_tool(tool_name, args)
```

The decoding step is needed because Claude delivers that input as JSON-encoded text rather than as an object. This follows from the `batch_tool` schema used with Claude on Amazon Bedrock, in which `batch_tool` invokes multiple other tools and each invocation's `arguments` field is declared with the type `string`.